Replacing the old memory is optional after a dream, the research-preview curation job in Claude Managed Agents: the dream leaves its inputs unmodified and undeleted, so a session can use the new store alone or next to the original. Inspect the result in the Claude Console or with the Memory Stores API, as with any workspace store, and delete or archive it if it disappoints. To use both stores, list them under `resources` in the Python SDK's `client.beta.sessions.create`:

```python
session = client.beta.sessions.create(
    agent=agent_id,
    environment_id=environment_id,
    resources=[
        {"type": "memory_store", "memory_store_id": store_id},         # input store
        {"type": "memory_store", "memory_store_id": output_store_id},  # dream output
    ],
)
```